**I assumed the clinical-trial-protocol skill from anthropics/life-sciences always writes in on-site visits at one fixed intensity for every trial. Is that how it handles monitoring?**

No. The skill's guidance for protocol Section 10.7 Clinical Monitoring allows on-site monitoring, central monitoring, or both, and it sets monitoring intensity by the study's risk level. On-site monitoring means a monitor visits the trial site, while central monitoring is remote review of the electronic case report form data. For the risk-based approach, the clinical-trial-protocol skill points to the FDA guidance titled "Oversight of Clinical Investigations — A Risk-Based Approach to Monitoring". A high-risk study is therefore monitored more intensively than a low-risk one.